**Which Claude build option leaves the most in my hands?**

*Senior backend engineer here. We have our own infrastructure and tooling, and I want to own the orchestration logic.*

Choose the Messages API. Among the three paths for building with Claude (the Messages API, the Claude Agent SDK, and Claude Managed Agents), it gives you the most control. You write the agent loop yourself, meaning the code that drives the agent from step to step, and you run your own tools and infrastructure. That control comes with owning the implementation. By comparison, the Claude Agent SDK supplies the loop and tool execution for you, and Claude Managed Agents has Anthropic host those along with the runtime.